An IT administrator at an architecture firm keeps the company's Claude Code plugin catalog on a file server and wants it to stay there. Staff see the message `is added but ignored`. He committed a declaration to the project repository's `.claude/settings.json`, and the message didn't go away.

The declaration is in the wrong place. Claude Code ignores a marketplace, meaning a catalog it installs plugins from, whose location is on a network drive, unless that marketplace is declared under the `extraKnownMarketplaces` setting in user settings or managed settings. A declaration in a repository's `.claude/settings.json` or `.claude/settings.local.json` doesn't count for this purpose.

To keep the marketplace on the network location, he moves the `extraKnownMarketplaces` declaration to managed settings. A staff member could instead put it in their own user settings.